**Some version IDs in our logs start with `skill_version_`, newer ones with `skver_`, and the oldest URLs use long numbers. Which work on the Claude Skills API now?**

When you call it without the `skills-2025-10-02` header, URLs identify a Skill version by its version ID, the `skver_...` form. IDs with the `skill_version_` prefix that you captured under the beta are still accepted as input. The long numbers are epoch-microsecond strings, the identifier that the beta uses in URLs; wherever you stored one, store the version's `id` instead or use `latest`. If all you want is the newest version, one request resolves it:

```
GET /v1/skills/{skill_id}/versions/latest
```